**Q: My understanding is that sonnet misses more reworded clauses in the Claude for Healthcare contracts skill, but the reader agents can make up for it if I'm willing to wait. Is that right?**

That matches the measurements in the skill's README. As the extraction model, sonnet scored 84% on paraphrase recall, the test of facts written in disguised vocabulary, and 87% on amendment-chain resolution in family mode. Its 500-document sweep took 565 seconds on the single test machine, and 9% of documents needed rescue. Reader agents, which pick up documents that the direct sweep can't finish, recovered the paraphrase gap, with 96% measured. The price was about 4× the wall-clock time.